The plugin catalog at Jamal's company is a single `marketplace.json` file behind an internal web server that demands a token, and the tokens expire quickly. Pasting a fresh one into his Claude Code settings every morning is wearing him out.

In `extraKnownMarketplaces`, the setting that registers plugin marketplaces, the `url` type fetches a `marketplace.json` file directly:

```json
{
  "extraKnownMarketplaces": {
    "internal": {
      "source": {
        "source": "url",
        "url": "https://plugins.example.com/marketplace.json"
      }
    }
  }
}
```

For authenticated access, that `source` object also accepts two optional fields beside `url`. The first, `headers`, lists header values directly. The second, `headersHelper`, names a command that prints headers whose values are too short-lived to list in `headers`, which matches Jamal's expiring tokens. `headersHelper` requires Claude Code v2.1.238 or later, so he confirms his version before switching.